**I'm new to running the Claude apps gateway. Our pods can't resolve public DNS at all, and everything outbound goes through a forward proxy. Is there a mode for that?**

Yes, it's called proxy-only egress, and it requires v2.1.277 or later. In this mode the gateway sends hostnames to your forward proxy without resolving them first. It suits a pod like yours, which reaches other hosts only through the proxy and can't resolve public DNS names, and it also suits a proxy that refuses `CONNECT` to an IP address.

Review the proxy before enabling it. Turn the mode on only when the proxy's allowlist is at least as strict as the gateway's own check. A proxy that connects anywhere it's asked removes the gateway's SSRF (server-side request forgery) guard for the requests it carries.